"Failed" says almost nothing about what to try next, whereas "The search query was empty; supply at least one keyword" identifies both the problem and the fix. When a `search_database` tool breaks during a Claude API conversation, the second kind of reply is the one that the application should pass back, since Claude can use the explanation to adjust its approach. Catching a tool's failure and returning an informative message to Claude in this way is known as graceful error handling.